Comparing results across the 5-series Opus and Sonnet models on the Claude API requires six separate model IDs, since each release is its own model. For version 5.6, use `claude-opus-5-6` or `claude-sonnet-5-6`; for version 5.5, use `claude-opus-5-5` or `claude-sonnet-5-5`. When the version is given as just "5", with no minor number, it should not be upgraded to the family's newest release. "Sonnet 5" means `claude-sonnet-5`, and "opus 5" means `claude-opus-5`.